A piano teacher's nephew is embedding her online lessons in her website, and she finds the meeting screen too cluttered for young pupils. She wants fewer buttons and no camera check before entry.

With Client View in the Zoom Meeting SDK for Web, `ZoomMtg.init()` has boolean options, all defaulting to false, that hide or skip interface parts. The Zoom plugin's Client View skill in anthropics/knowledge-work-plugins lists them: `disableInvite` hides the invite button, `disableCallOut` the call out option, `disableRecord` the record button, and `disableJoinAudio` the join audio option. `disablePreview` skips the audio/video preview, `hideShareAudioOption` hides the "Share tab audio" checkbox, and `disablePictureInPicture` turns off PiP mode. `disableZoomLogo` removes the Zoom logo but is deprecated.

```javascript
ZoomMtg.init({
  leaveUrl: '/meeting-ended',
  disableInvite: true,
  disableCallOut: true,
  disablePreview: true
});
```